**The three variables that `env -u` strips from Compose commands**

`env -u` is placed before `docker compose` so that a shell's values of `ANTHROPIC_BASE_URL`, `ANTHROPIC_API_KEY` and `ANTHROPIC_AUTH_TOKEN` don't reach a self-hosted Claude Managed Agents server:

```bash
env -u ANTHROPIC_BASE_URL -u ANTHROPIC_API_KEY -u ANTHROPIC_AUTH_TOKEN docker compose logs -f cma-server
```

An agent running the setup for a person adds it to each `docker compose` command. The risk it guards against arises with `docker compose up` in a terminal whose variables point at the self-hosted server: Compose passes them on, and the server calls itself in place of the Claude API.